**Delete one block to fix this JSON reply**

This message is invalid as an answer to a tool call that Claude's code is waiting on:

```json
{
  "role": "user",
  "content": [
    {
      "type": "tool_result",
      "tool_use_id": "toolu_01",
      "content": "[{\"customer_id\": \"C1\", \"revenue\": 45000}]"
    },
    { "type": "text", "text": "What should I do next?" }
  ]
}
```

Removing the final `text` block leaves the `tool_result` alone in `content`, which is the valid form. The requirement comes from programmatic tool calling on the Claude API, where tools are invoked from the code execution container (`code_execution_20260120` or later).